**Q: In what order do Claude for Manufacturing skills look for my open RFQs, supplier tracker and dashboard links?**

They follow four steps every time they read or write `## Open inquiries`, `## Sourcing events` or `## Dashboards`:

1. The `Open work: <company>` page, brought in with `install --kind work`, which puts the blocks at `work_path`.
2. An older block in `CLAUDE.local.md` (Claude Code) or the project's memory (Cowork).
3. A table you paste. A send history is never reconstructed.
4. Asking you, if nothing is found.

An older block is read, then moved to the page on the skill's next write with this `plant_setup.py` command:

```
migrate --from <that file> --company <company>
```

The skill never deletes the old copy or keeps writing to it. It tells you that the copy is untouched and that you can delete it.